A contractor maintains one upload-screening server for two clients, a ceramics maker and a freight broker, both on Claude Enterprise. The broker's organization has zero data retention and customer-managed keys; the ceramics maker has neither. She has opened a code branch for the broker, expecting different behavior.

The branch is unnecessary. File checks, the beta feature that sends details of covered claude.ai uploads to an organization's AI security server, work the same way regardless: zero data retention and customer-managed keys don't change them. For both clients, the server receives a request called a file frame and returns `allow` or `deny`.

What does differ between clients is their own configuration, such as **Send file content**, the size limit and the **File verdict timeout (ms)**. Availability is a separate matter, since some organizations, such as those on a HIPAA-ready Enterprise plan, can't use file checks.